**One key, three events: what the published set should contain**

Receivers of agent identity tokens from self-hosted Claude Managed Agents (MCP servers and gateways) check the tokens against the public key set that you publish. Three events alter that set, and each has its own correct contents.

During a *planned change*, old and new keys sit side by side. The new key appears first, and signing with it waits until no receiver lacks it. The old key, covered by `published_key_files`, stays for as long as tokens signed with it remain unexpired.

After a *leak*, the overlap is dropped. The set that you publish right away holds a new key and nothing else, and the leaked key stays out of `published_key_files`. Clear the web host's cache, restart every server with the new key, and verify that each one logs the new ID as `signing_key_id`. Even then the leaked key works at any receiver that still has the former set. Each owner therefore fetches or pastes the new set at once, confirms that all instances have dropped the leaked key, and next revokes every session or credential issued for your tokens.

A *rollback of an upgrade* can undo that work. The older release starts from its old values files or Compose directory. Consider a team that replaced a leaked key in March and rolls back in April to a directory from February. If that directory holds or names the earlier key, the team first swaps in the key in use along with its files. It then also matches `published_key_files` to the current settings, because February's list can bring the leaked key back into the set.